**How to keep an `ant apply` agent file and a Python script in step**

Some teams define the same Claude Managed Agents (beta) agent twice, once in Python and once in an agent file for `ant apply`. These steps turn on dynamic workflows, which let the agent run many-piece jobs across several agents, in both places.

1. Confirm that the Python SDK is 1.13.0 or later. From that release on, the SDK types the block as `BetaManagedAgentsMultiagent20261001Params` (TypeScript uses the same name) and types each `workflow_run.*` event. Rely on those types instead of writing your own.

2. Pass the block to `agents.create()`, together with a system prompt line on when to start a run:

```python
agent = client.beta.agents.create(
    name="Codebase Scanner",
    model="claude-opus-5-6",
    system="You find uses of deprecated functions. When asked to scan a whole repository, start a workflow run that reads files in parallel and combines the findings. Check one or two files yourself, without a run.",
    tools=[{"type": "agent_toolset_20260401"}],
    multiagent={"type": "multiagent_20261001", "workflows": {"type": "enabled"}},
)
```

3. Put the identical block in the agent file's YAML frontmatter (the agent's other settings are omitted here):

```yaml
---
multiagent:
  type: multiagent_20261001
  workflows:
    type: enabled
---
```

4. Give both definitions the same prompt line. Enabling `workflows` makes runs possible, and the agent should also be told when to use them, so the line is never skipped.

5. Check that the line draws a boundary. It names the large tasks of the agent's domain: a whole-repository scan here, and checking many sources or reviewing more than a few contracts for other agents. It also names the small tasks that the agent does alone. Reject any wording like "always use a workflow run", since every agent in a run spends tokens.